**Should an async tool's output say which job it came from?**

*Each result already has a `tool_use_id`, so naming the job again in the text feels redundant.*

Include it anyway. With async tools on the Claude Messages API, where a slow call is answered with a running result and its outcome is sent later, the output should repeat whatever identifies the work. That applies to error output as well as success.

Anthropic's async tool loop tutorial does this with its slow `run_tests` tool, whose output begins with the package's name. The Python cleanup follows the same pattern for a stopped call, building its text as `f"{packages[tool_use_id]}: {stopped_text}"`, where `packages` supplies the name and `stopped_text` explains the stop. For the api package, that reads "api: This tool call was stopped before it finished. Its outcome is unknown."